An outdoor wedding is set for Saturday afternoon, and the planner has three separate questions. Days ahead, he wants to know whether to reserve a tent. On the morning itself, he wants to see how the afternoon will unfold. Just before the ceremony, he wants to know whether rain is about to start.

The AccuWeather® plugin in the Claude marketplace covers each of these time scales. Its listing says that it gives access to daily forecasts, hourly forecasts and Minute-by-Minute® precipitation forecasts. The daily view suits the tent decision, the hourly view suits the morning check, and the Minute-by-Minute® forecast suits the last call. The listing also names severe weather notifications, which matter if a storm threatens the venue. He gets all of these by adding AccuWeather® to Claude from its marketplace page.